An accountant is preparing a look back at last year's Claude spending. One field office's organization has since been deactivated, and cross-organization reporting was only switched on in her Claude for Government tenant last week. She expects gaps and starts digging through old emails for the missing numbers.

The digging may be unnecessary. A tenant usage key (beta) reads usage and estimated cost across organizations through the Analytics API. While the **Tenant usage keys** setting is on for the tenant, the key can read every organization in the tenant that isn't excluded, active or deactivated alike. It can also read usage from before the setting was turned on.

The exception is an excluded organization, meaning one whose own **Config** page settings keep it out of these keys. If the field office isn't excluded, her script can read its history.